**`disableBundledSkills` (Claude Code setting)**

The `disableBundledSkills` setting turns off bundled skills, the prompt-based skills that Claude Code includes. There is one exception: `/doctor`, the setup checkup, stays typable while the setting is on. Hiding `/doctor` takes a separate step. Either set the `DISABLE_DOCTOR_COMMAND` environment variable, or add this entry to `skillOverrides`:

```json
"doctor": "off"
```